**Q: If a colleague swaps a credential inside one of our vaults, will `ant apply --dry-run` report it as drift?**

No. `ant apply`, the Anthropic CLI command that syncs Claude Managed Agents resources from files in your repo (it needs `ant` 2.18.0 or later), treats a vault as a container only. The vault file creates the vault and renames it. The credentials inside are never read or diffed, so they can't show up in a plan. You add them separately, with `ant beta:vaults:credentials create` or through an SDK.

Credentials are one of three things that `ant apply` doesn't manage at all. The other two are uploaded files and sessions.